`use-zapier.md`, the Zapier reference for the build-connector skill in Anthropic's Small Business plugin, names three ways a Zapier connection breaks. The owner may disconnect the app account inside Zapier, which breaks every call using that connection at once. Zapier may deprecate a trigger or action version, usually with notice in its changelog and nowhere the owner looks. Or the task limit may be reached, which can block calls silently depending on the owner's plan settings.